**Send what is ready, when it is ready**

Three calls are open, and the one that arrived last has finished first. Its result can go out now: a Claude Managed Agents client need not respect arrival order or wait for the session to leave `running`. Holding the result to see whether a fourth call turns up is the mistake to avoid, since the server may release that fourth call only after the open ones have answers. These reply rules apply to sessions created with `async_tools={"type": "enabled"}`, the feature known as async tools.